Abstract advice about software rollouts never sticks for Sam, an operations analyst at a travel company who is assisting with Claude Enterprise. He learns best by watching someone else make a choice before he has to make the same one.

The Claude Academy course "Deploying Claude Enterprise with Confidence" teaches in that way. Its running example throughout is Pluto, a fictional company. Every decision is shown on this concrete organization before learners make it for their own. Sam would see how Pluto handles each of the five decisions, which are Structure & Identity, Access, Governance, Spend, and Visibility. After each example, he makes the decision for his own company and records it, along with its owner, in the course's work-along companion.